Who at Anthropic can look at the results after automated safety monitoring has checked a Claude Platform organization's prompts and responses? A small, specialized group of approved reviewers can, and their work is called Anthropic Human Review. The default setting for it is on whenever a workspace is new and keeps its data in Anthropic-managed storage.